**Keeping a sample mod for everyday use**

Yuki, a research software engineer, has loaded Anthropic's `replay-theater` sample with `--plugin-dir` every morning for a week, because that option loads it for one Claude Code session. She wants it to stay.

The sample is a mod, and mods install as plugins from a marketplace. Yuki adds the `claude-code/mods` directory of her `claude-code-playground` clone as a marketplace, then installs the mod from `claude-code-playground-mods`, following the plugin name, `@`, marketplace name pattern:

```
/plugin install replay-theater@claude-code-playground-mods
```

She should pick a lasting location for the clone first. This marketplace points at her local clone, so the mod stops loading if she moves or deletes it. Like the other samples, `replay-theater` is shared as is, without support, and runs with her permissions.